**Doesn't any skill with a Word document get flagged Caution? That's what I saw a while back.**

That was the behavior before Claude Desktop 20.10192.0. With skill scanning on in Claude Desktop on third-party (3P), version 20.10192.0 or later gives a **Pass** to a skill or plugin whose other content passes and that contains Office files that can't hold macros, such as `.docx`, databases, or media files such as `.webp`. The exception is a file that doesn't begin as a file of its type does. Macro-capable Office files such as `.docm` still lead to **Caution**. A **Pass** here doesn't mean that the document was read: the scan can't open these files, and its model sees their names at most.